# Review of a launch plan: Sign in with Claude

A developer drafted the plan below for publishing a Sign in with Claude (beta) OAuth app from the Claude Console. The app is a confidential client, so its back end authenticates it with a client secret or signed JWT. It takes the standard review path.

> 1. Use our hosting service's shared domain for the homepage.
> 2. Pick the final hostname after launch.
> 3. Register the connector's redirect URI later.
> 4. Set up client authentication once approved.
> 5. Submit from our staging workspace, with the Settings tab edits still open.

**Item 1.** A hosting service's shared domain doesn't qualify. Put the homepage on a domain you own, and set it on the **Appearance** tab or in the **Prove your domain** checklist step. You need the ability to change its DNS records unless the organization has proven the domain before.

**Items 2 and 3.** Do both before publishing. Edits made afterward can trigger a review and restrict who signs in. A redirect URI, the address the browser returns to, must also be on a proven domain when you add it later.

**Item 4.** The order is reversed. Confidential clients need client authentication in place before the app is published.

**Item 5.** The Console sends reviews only from the organization's default workspace, and it refuses to publish while any tab has unsaved changes.

**Revised final step.** From the default workspace, save everything and click **Submit for review** on the app's page. Work through **Prove your domain** and **Include your connectors** if they appear, select any terms checkbox, and click **Submit for review** once more. Approval then lets any Claude user sign in.